**Q: I've got average revenue per group already computed. Can't I just average those figures to get the overall number?**

No, that gives wrong results when group sizes differ. The `/validate-data` skill, part of the data plugin in Anthropic's knowledge-work-plugins repository, names this pitfall "average of averages" and shows it with an illustrative example. Group A has 100 users with average revenue of $50, and Group B has 10 users with average revenue of $200. The wrong method gives ($50 + $200) / 2 = $125. The correct weighted average is (100*$50 + 10*$200) / 110 = $63.64. The skill's rule is to always aggregate from raw data and never average pre-aggregated averages.